**Q: I keep mixing up two skills in Anthropic's Investment Banking Plugin. I think datapack-builder is the one that writes the CIM. Have I got that right?**

No, the skill that writes the CIM is cim-builder. Both skills belong to the Deal Materials category of the Investment Banking Plugin in the anthropics/financial-services repository, and both involve CIMs (Confidential Information Memorandums), but in opposite directions.

The cim-builder skill drafts Confidential Information Memorandums, so the CIM is its output. The datapack-builder skill builds data packs from CIMs and filings, so CIMs are one of its inputs. Use cim-builder when you need a memorandum drafted, and datapack-builder when you have CIMs and filings and want a data pack built from them.